The on-call handbook at a company that makes crop-disease reports for farmers had a one-line escalation step: "Tell Anthropic it's broken." When the company's AWS account failed to verify in Anthropic's Verification Portal, the engineer on duty had no idea what to send, and she decided to turn that line into a template.

A request about a linked cloud account, sent to the Anthropic account team or to Anthropic support, should carry three items, so her template has three fields:

```
Organization name:
Account ID:
Exact message:
```

The first field names the organization. The second holds the ID of the cloud account in question. The third takes the message word for word, such as “Couldn’t verify access”, and never a paraphrase. The same template serves for a Google Cloud project or an Azure subscription.